**An agent that only looks things up**

Webpages and search results are written by people outside your team, so the agent that reads them should be unable to edit files or records. Claude Managed Agents (beta) supports giving that agent just the two web tools, `web_search` and `web_fetch`, with an `allowed_domains` allowlist on both. Its system prompt asks for brief answers in a format you choose. Two outbound paths remain: the search provider receives its queries, and the sites it may fetch can receive part of what it has read. Among the three agents of a lead, fetcher and writer split, this one is the fetcher.